Hotel groups use a guest-review summarizer written in Python, and its developer prepends "Client: Harbor Inns" to each prompt to record whose traffic it is. That text attributes nothing, because a Claude API request without a user profile is attributed to no customer. A user profile is a one-time registration of an end customer, identified by a `uprof_` ID. Tagging requests with it lets a safety enforcement action apply to that customer instead of the whole organization.

In the Python SDK, the ID is the `user_profile_id` argument of `client.messages.create`, next to `model`, `max_tokens` and `messages`:

```python
profile = client.user_profiles.create(name="Harbor Inns")  # once per customer

message = client.messages.create(
    model="claude-opus-5-6",
    max_tokens=16000,
    messages=[{"role": "user", "content": "Summarize this week's reviews."}],
    user_profile_id=profile.id,
)
```

Every request made for Harbor Inns should carry the argument. Profile creation isn't idempotent, so later requests reuse the stored ID.